`BetaManagedAgentsUserCustomToolResultEventParams` is the Anthropic Java SDK class that carries a custom tool's result back to a Claude Managed Agents session. Its builder takes the ID of the call being answered and the result text. The built event is added to `EventSendParams` and sent to the session. Both classes are in `com.anthropic.models.beta.sessions.events`.

```java
import com.anthropic.models.beta.sessions.events.BetaManagedAgentsUserCustomToolResultEventParams;
import com.anthropic.models.beta.sessions.events.EventSendParams;

client.beta().sessions().events().send(session.id(), EventSendParams.builder()
    .addEvent(BetaManagedAgentsUserCustomToolResultEventParams.builder()
        .customToolUseId("sevt_abc123")
        .addTextContent("All 42 tests passed.")
        .build())
    .build());
```

Check the call's `evaluated_permission` first: confirm an `ask` before running, and never run or answer a `deny`.